**Adding, reading and removing data set records**

Creating a record in a data set, getting one and deleting one correspond to the tool names `createDataSetRecord`, `getDataSetRecord` and `deleteDataSetRecord`. Two listing tools round out the group: `listDataSetRecords` for records and `listDataSets` for the data sets. These five make up the data set share of the 24 tools that the Claude marketplace shows for the Process Street integration.